A cron-scheduled deployment in Claude Managed Agents (beta) needs at least one event that starts each run, so an empty list will not do. Two types count as a start: `user.message` and `user.define_outcome`. A third type, `system.message`, may appear as well, although the equivalent list on a session does not accept it and it is not one of the two starting types. All of these go in the deployment's `initial_events` field.